**What to review before relying on Claude Platform API tracing**

*Hey! Before I build alerts on top of OpenTelemetry API tracing for Claude, I'd love to know whether delivery has any rules or caps. Is that written down?*

It is. API tracing is the kind of Claude Platform tracing that you set up by adding a destination, and it has documented delivery rules, limits and delivery errors. All three are at `https://platform.claude.com/docs/en/manage-claude/opentelemetry/api.md`. Two related topics share that page: `traceparent` propagation and workspace selection. You will also find there how to add the destination through the Admin API or the Console. Read the limits and the delivery errors first, since your alerts will need to account for them.